Refining an analysis step by step is possible when Claude is connected to Sisense. A user starts with a business question in ordinary words, and Sisense handles building and running the query that produces the figures. After charting them, the user can ask for a filter, a different chart type or another breakdown of a metric, and every request extends the previous one. The connector that supports this is Sisense MCP.